# How machine hours are recorded and reused in quote-build

In Anthropic's Claude for Manufacturing plugin, the quote-build skill takes the hours for each operation from a ladder of sources whose levels are called rungs: current routing, closed-job actuals, the confirmed design, and first principles. Within Chain 1, the plugin's quoting sequence, pricing waits on Gate 3 at step 8, where the design, tolerance reading and operation list are confirmed. Only a recorded override replaces that gate, even for a repeat part. Two gates precede it: sending the open questions at step 4 and confirming the bid/no-bid at step 5.

Several rules limit what a rung may contribute. A routing written for an earlier revision appears as superseded, the new revision is never priced on it, and the next rung supplies the hours. Actuals that agree to within 1% are labelled `probable_standard` and are shown, but never above a geometry-derived estimate. A `draft` geometry estimate contributes hours only on the estimator's say-so in the run, which the internal sheet records. A Plant context value tagged `assumed` is used with a label, and is named as a variance driver where it explains more of a gap than the threshold.

The results appear in the hours-basis table on the internal sheet. For each operation it gives the rung, path, cutting-data basis, setup and run hours with their range, every other rung with its variance, the variance drivers, and the toolpath check where the CAM path ran. Any `cost_down_proposals` from the geometry estimate sit there, internal only.

An operation record, defined in `reference/hours-ladder.md`, stays with the quote. On a price counter Claude re-derives affected lines from it, without patching the total or reopening CAD, and says that margin moved if price fell with scope unchanged. A new drawing revision returns to `rfq-to-quote` step 7.